October 15, 2026 is the date on which Enterprise plans get Claude's document-writing feature switched on by default. Ahead of that day, owners of an Enterprise organization can enable it themselves by going to Organization settings > Artifacts. People on Free, Pro, Max, Ultra, and Team plans have nothing to switch on, because for them it is already active by default. The feature offered across all six of these plans is Claude Docs.